Linked billing on Claude Platform relies on the user profile to identify the customer to bill. A user profile is the record you create once for each end customer so that Anthropic can tell that customer's Claude API requests apart from yours and from other customers'. The billing role applies only if you use Linked billing. User profiles by themselves change neither billing nor pricing.